Whenever the invoice layout changes, the developer of a bookkeeping agent registers a brand-new custom skill with a name ending in "final", then "final-2". Nobody can tell which entries belong together.

The Claude Skills API handles revisions within a single skill, because skills are versioned. A revision is added under the existing skill's ID with CreateVersion, and ListVersions shows the versions that skill has:

```
POST /v1/skills/{skill_id}/versions
GET  /v1/skills/{skill_id}/versions
```

All the invoice layouts then stay under one `skill_id`. A Claude Managed Agents (beta) agent definition can name a particular version in its `skills` array, for example `{ "type": "custom", "skill_id": "skill_abc123", "version": "1" }`. The Skills API endpoints themselves are out of beta and need no beta header.